**How to choose a response to an MCP error event in Claude Managed Agents**

Suppose your application is reading the event stream of a Claude Managed Agents session (beta, header `managed-agents-2026-04-01`) whose agent uses a Model Context Protocol (MCP) server. These steps turn an MCP error into a decision.

1. **Expect the session to be alive.** An unreachable server or a rejected credential does not prevent the session from starting, and you can go on interacting with it. The signal is a `session.error` event.

2. **Identify the server.** The event carries `mcp_server_name` and `retry_status`. In Java and PHP these are `mcpServerName` and `retryStatus`. C# uses `McpServerName`, Go uses `MCPServerName`, and both use `RetryStatus`.

3. **Branch on the error type.**
   - `mcp_connection_failed_error` says that the server was not reached. The cause is a network error, a timeout, a non-authentication HTTP failure, or the organization having turned off the MCP connector.
   - `mcp_authentication_failed_error` says that authentication failed. Either the server refused the credential from the attached vault (the collection of credentials passed at session creation), or it demanded authentication when no matching credential was configured, or an OAuth token refresh failed.

4. **Pick an action.** The choice belongs to you, and there are three options. Block further interaction when the task cannot proceed without that server. Trigger a credential rotation when the evidence points to a rejected credential. Let the session continue without the affected server's tools when the work can be done without them.

5. **Watch the next retry.** The platform tries the connection again the next time the session moves from `session.status_idle` to `session.status_running`, so that transition is where you learn whether a recovered server or a rotated credential has solved the problem.